A roofer's outreach has just gone out, and he asks what to do now that replies may start arriving.

After a run, the grow-pipeline skill in Anthropic's small-business plugin closes briefly and offers next steps. The natural one is `speed-to-lead` ("leads are going cold"), which catches the replies and new inbound this outreach generates before they cool. Two others are nearby. `/reactivate` ("win back quiet customers") is for customers already lost. `growth-pulse` ("is my marketing working") shows whether the pipeline push appears in the numbers.

Claude is told to offer at most three and to skip any offer the owner already declined in that session. If the roofer turned down `/reactivate` earlier in the conversation, it is not offered again at the close.